**Worked example: counting votes in the math-olympiad skill**

The math-olympiad skill, from anthropics/claude-plugins-official, checks competition proofs with verifier agents that each return HOLDS, HOLE FOUND or UNCLEAR. A HOLE FOUND report also quotes the problematic step, names the check that fired (or "other"), explains why the step breaks, and says whether it is fixable ("yes with X" or "no, fundamental").

In step 5 the candidate solutions are ranked by verdict and verifier confidence, and the top one faces up to 5 fresh verifiers. Confirmation takes 4 HOLDS, while refutation takes 2 HOLE FOUND. The skill explains the asymmetry this way: one flaky verifier shouldn't kill a correct proof, but two independent dissents are a real signal. A "pigeonhole early exit" stops launching verifiers once the outcome is decided.

Suppose four different proofs go to a vote.

- For proof A, the first two verifiers both say HOLE FOUND. It is refuted, and the remaining 3 calls are saved.
- For proof B, three verifiers give 3 HOLDS and 0 HOLE. One more is launched. If it says HOLDS, the count reaches 4, the proof is confirmed and the 5th call is saved.
- For proof C, three verifiers give 2 HOLDS and 1 HOLE. The outcome is undecided, so 2 more are launched.
- For proof D, the final tally is 4 HOLDS and 1 HOLE. It is confirmed despite the single dissent.

Throughout the vote, no verifier sees another's verdict or the solver's thinking trace, a rule the skill names "dual context-isolation". Each believes it is the first. The agent that wrote the proof is never among the voters.